**Organization roles and how many Primary Owners to keep**

*Q: I thought tenant administrator was just the top entry in the role list for a Claude for Government organization, and that there's only ever one Primary Owner. Have I got that right?*

Neither part is right. The organization roles in Claude for Government are User, Owner, and Primary Owner, and they are set from a member's Role dropdown on the Users page. Tenant administrator is separate from these roles: tenant administrators manage the tenant, your agency's whole deployment, while owners manage their organization.

An organization can have more than one Primary Owner, and you should keep at least two, so that one can always promote a replacement. If directory groups set roles through directory sync, change the group in your identity provider.